Rahul supports the computers in a university biology department. A postdoc got a new workstation, and Rahul moved her Claude folders across himself. He can see the files on the disk, yet she opens the app and finds none of her earlier chats about the grant draft.

The app is Claude Desktop on third-party (3P), which stores a user's conversations and settings on the device. An administrator can move that data by copying the user's application-data directory and related folders to the same paths on the new device. The files being present isn't enough, because the user must own the copied files.

Ownership is therefore something for Rahul to check whenever chats, tasks, Code sessions, or projects are missing after a copy. If the postdoc does own the files, he goes on to compare the `ant-did` file's contents and the organization on both devices.